**I figured pinning a dated model ID in my cookbook example would be the safest choice. Is that what the Claude Cookbooks maintainers want?**

No, the opposite. The CONTRIBUTING.md of anthropics/claude-cookbooks says never to use dated model IDs, and to use model aliases when they are available because they are easier to maintain. The current models it lists are `claude-opus-5-5`, `claude-sonnet-5-5`, `claude-fable-5-1` and `claude-haiku-5-5`. Of these, it calls `claude-haiku-5-5` a good low-cost default for examples. Claude automatically validates model usage during PR reviews, so your choice gets checked. The guide also points contributors to https://platform.claude.com/docs/en/about-claude/models/overview for the current models.